The clinical-trial-protocol skill in Anthropic's anthropics/healthcare repository sets procedures for participants who have withdrawn from a study. The specific reason for withdrawal is recorded in the electronic case report form (eCRF), and the participant is encouraged to complete a safety follow-up visit. All data collected before withdrawal are included in analyses, and the participant stays in the intent-to-treat (ITT) population. Withdrawn participants are not replaced unless the protocol specifies otherwise.